Three unrelated checks that take 10, 20 and 30 seconds cost a minute in sequence, but about 30 seconds when they overlap. A Claude API agent gets that overlap by sending each check as its own request, with its own context, and taking back nothing except the finding. Those requests are subagents. Spending may go up, since each of them has a context to read, so compare the main agent's cost plus the subagents' cost against whatever cost limit the project has set.